**Three ways to observe client-side fallback**

Retries made inside an SDK are easy to miss. Client-side fallback, the beta Claude SDK middleware that resends a refused request to fallback models chosen by the developer, can be inspected in three places.

The response is the first. Its `model` field and its `fallback` blocks together show which models ran.

Usage data is the second. To check that the fallback credit applied, read `usage.fallback_credit`, and read it on a non-streaming response.

The request path is the third. An SDK middleware registered after the fallback middleware sees every request, so a logger in that position records each attempt.

These tools help explain one surprising result: a stream that ends in a refusal while fallback models remain on the list. In a stream, the middleware needs a credit token in order to continue on another model, and some refusals come without one. The specific cases differ by SDK. The developer can either send the request again without streaming or handle the refusal in application code. The non-streaming retry also yields the kind of response on which `usage.fallback_credit` can be read.

All of this applies to the supported models:

- Fable: claude-fable-5-2, claude-fable-5-1, claude-fable-5
- Mythos: claude-mythos-5-2, claude-mythos-5-1, claude-mythos-5
- Opus: claude-opus-5-6, claude-opus-5-5, claude-opus-5
- Sonnet: claude-sonnet-5-6, claude-sonnet-5-5
- Haiku: claude-haiku-5-5